# Worked Example: Work Orders in the Morning Brief

Suppose an owner using Anthropic's Small Business plugin asks Claude to connect ServiceTrade. The plugin's build-connector skill guides the request as follows.

**Narrow the request.** The skill tells Claude to build only what was scoped, whichever path is used, and it contrasts two versions:

```
Bad:  Connect ServiceTrade.
Good: Pull open work orders daily, with customer, description, and assignee,
      so they appear in the morning brief.
```

The first is a project with no definition of done. The second, in the skill's words, is "buildable this afternoon and testable against a known answer." Further endpoints can wait until something needs them, because building the entire API surface at the start leaves unused code to secure and maintain.

**Look for a ready-made connector.** If the Claude connector directory or the MCP registry has a connector or MCP server that covers this need, it is the choice. Another party maintains it, vendor API changes do not break it, and nothing custom is involved. The remaining work is to install, authenticate and verify scope, usually a matter of minutes.

**If the answer is Zapier, quote the cost first.** The skill supplies sample wording with a daily volume and a tier:

```
This works through Zapier. Roughly 40 tasks a day at your volume, which is
their USD 30 tier. Fine if that's worth it — worth knowing before we build.
```

An owner surprised by a monthly bill will blame the integration.

**If the answer is a daily file export, state the lag.** Latency is the export's main weakness. The scoped request asks only for a daily pull, but a daily export cannot serve any need for same-hour data, and the skill tells Claude to say so before the owner discovers it.